**Rubric grading on a self-hosted server?**

*Planning a migration. Our hosted Managed Agents app defines outcomes so that a grader checks each result against a rubric. Which setting enables that when we self-host?*

Outcomes aren't available on a self-hosted Claude Managed Agents server, so plan to change that part of the app. A `user.define_outcome` event sent to the server gets a `400` error. Describe the task in a `user.message` event instead. In the Python SDK:

```python
import os

from anthropic import Anthropic

client = Anthropic()
client.beta.sessions.events.send(
    os.environ["SESSION_ID"],
    events=[
        {
            "type": "user.message",
            "content": [
                {"type": "text", "text": "Write a changelog with one line per fix."}
            ],
        },
    ],
)
```

The message tells the agent what to do. It doesn't bring in a grader to check the work.